# Change review: console settings for a self-hosted Claude Managed Agents server

A teammate proposed four changes so that colleagues can use the console, the webpage that a self-hosted Claude Managed Agents server serves alongside its API. The server's address is `https://cma.example.com`. The reviewer's comments follow.

**Change 1: append the terminal-login application's audience to the end of `audiences` in the issuer entry.**
Please move it to the top of the list. The console signs people in through the identity provider application that was registered for the terminal login, and it compares every token with the first entry of `audiences`. That application's audience therefore has to come first.

**Change 2: share a plain HTTP link to port 8400.**
Colleagues on other machines won't be able to sign in. Without HTTPS, console sign-in succeeds only at `localhost` or `127.0.0.1`. Place a proxy that terminates TLS in front of port 8400, and share the HTTPS address.

**Change 3: register `https://cma.example.com` as a redirect URI.**
Two corrections are needed in the identity provider. The second redirect URI on the terminal-login application takes a trailing slash, so it should read `https://cma.example.com/`. The origin, `https://cma.example.com`, must also be allowed for cross-origin (CORS) requests, and this change leaves that out.

**Change 4: add this block to the settings file.**

```yaml
console:
  serve: false
```

Remove it, because it does the opposite of what the change intends. The server serves the console by default, so nothing has to be added to enable it. With this block in place and the servers restarted, the console is no longer served, although agents and sessions continue to work through the API.